To test failures offline, the developer of a bike-share support bot keeps a folder of canned API responses. He needs one for the case where a model is refused because of the workspace's storage setting, and he has been making up the wording.

The Claude API sends a specific body. Covered Models require 30-day data retention unless the organization qualifies for zero data retention with them. When the configuration doesn't meet that requirement, Claude Opus 5.6 and Claude Fable 5, 5.1 and 5.2 return status 400 with:

```json
{
  "type": "error",
  "error": {
    "type": "invalid_request_error",
    "message": "In order to access this model, your organization or workspace must have data retention enabled."
  }
}
```

This fixture doesn't represent Claude Mythos 5, 5.1 or 5.2. For those models, the same shortfall yields a 404 `not_found_error`, which can also mean a lack of access to the model.